When Claude Code hands a task to a helper that has a context window of its own, that helper is called a subagent, and the tool call that creates it is `Agent`. The same tool can start a teammate instead, under two conditions: the agent teams feature is enabled, and the call includes a `name`.